# Porting note: usage field names across Managed Agents SDKs

Code that reads cost data from Claude Managed Agents (beta, header `managed-agents-2026-04-01`) needs some renaming when it moves between SDK languages. The table lists the names involved.

| Value | Default name | Java, PHP | C#, Go |
| --- | --- | --- | --- |
| Usage object | `usage` | `usage` | `Usage` |
| Budget | `budget` | `budget` | `Budget` |
| List cost | `list_cost` | `listCost` | `ListCost` |
| Active time | `active_seconds` | `activeSeconds` | `ActiveSeconds` |

List cost is consumption priced at public list rates, given as a whole number of cents in a string together with a currency code.

**Where these names appear.** The session object has a usage object, and each thread of the session has its own, which also carries list cost and active time. A `session.usage` event delivers the session's cumulative totals as a snapshot. That snapshot contains the usage object, and it contains the budget when the session has one, so ported code must handle a snapshot without a budget.

**Behavior to preserve in the port.**

1. Keep reading the session-level list cost for the total. A Go loop that adds `ListCost` over all threads won't match it exactly, for two reasons: thread figures are rounded independently, and they omit the session's running-time cost. The session's number is the authoritative one.
2. Don't replace event handling with a polling loop. `session.usage` can be read from the live session stream or from the event history.
3. Don't add a timeout that expects regular updates, because no timer drives this event. The session sends it immediately before going idle, regardless of stop reason, and when a thread pauses at a session budget, which is the session's spend cap.